# Questions and answers: what hooks could change after Claude Code 2.1.300

Hooks let your own code step in when Claude Code is about to do something. The release of October 14, 2026, version 2.1.300, adjusted how far several hooks reached.

**Can a PreToolUse hook slip an extra key into a tool call?**
No. Starting with 2.1.300, the `updatedInput` returned by a PreToolUse or PermissionRequest hook passed through the validation applied to Claude's own input. Keys that were unknown got dropped.

**What if the rewritten input is invalid?**
When the tool rejected the input, the call was denied.

**Does a `setMode` update work in Cowork cloud sessions?**
In Cowork cloud sessions, a `setMode` update inside a `PermissionRequest` hook's allow was changed to be ignored. Everything else in that approval still took effect.

**Did any hook gain power?**
Two mod hooks did. `agent.spawn`, which had been limited to refusing workflow agents, gained support for rewriting a workflow agent's `prompt` and `model`. A new hook, `prompt.change`, was raised whenever the prompt box's text changed with no typed edit behind it: an undo, a clear, a history entry being recalled, or a fill from a plugin.

**How does a carried workflow restart in a background session?**
Background sessions stopped running a carried workflow from the handoff file. They resumed it through the Workflow tool's approval instead.